Whether a company builds on AWS, Google Cloud, or Microsoft Foundry, it has a way to run the legacy Opus model released on February 5, 2026. AWS customers choose between Claude Platform on AWS and Amazon Bedrock (bedrock-runtime). Google Cloud customers choose between the Anthropic managed and Google managed versions of Claude Models on Google Cloud. Counting Microsoft Foundry and the Claude API itself, six platforms carry Claude Opus 4.6.